Airwallex AgentOS, a plugin in the Claude plugin marketplace, is described in its listing as a bundle of two things: pre-built finance Skills and MCP (Model Context Protocol) servers. The listing also mentions a public CLI, or command-line interface, whose stated role is to connect the user's agent to Airwallex's capabilities.